A report that is drafted in Word and then exported to PDF involves two document types, and one Claude Messages API request can cover both. The same is true when your own domain logic feeds a generated document, or when Excel analysis ends in PowerPoint slides. The technique is combining Agent Skills, by listing each needed Skill in the request's `container`. Keep that list to what the job requires, because including Skills that go unused has a performance impact.